Suppose a Claude Managed Agents session should use a cloud environment with limited networking in which package managers and MCP servers are allowed. In Python, that takes a name plus a configuration dictionary holding the environment type and the networking settings. The result exposes `environment.id`, an `env_...` value that a session later receives as `environment_id`. The SDK method that does this lives in the beta namespace and is called `client.beta.environments.create`:

```python
import anthropic

client = anthropic.Anthropic()

environment = client.beta.environments.create(
    name="my-dev-env",
    config={
        "type": "cloud",
        "networking": {
            "type": "limited",
            "allow_package_managers": True,
            "allow_mcp_servers": True,
        },
    },
)
```